Ticketing system APIs steer how a Claude-based ticket routing script joins a support workflow. What those APIs offer determines which of two designs you adopt. One is push-based, where the ticketing system notifies your code with a webhook event. The other is pull-based, where your code collects the latest tickets on a schedule. Whichever design the APIs lead to, the script that asks Claude to classify tickets must be wrapped in a service.